**Auto mode and the local GitHub connector's write tools**

Auto mode lets a task call the write tools of the built-in GitHub connector without a prompt in Claude Desktop 19.39161.1 or later on third-party inference. That includes the seven irreversible tools: `merge_pull_request`, `push_files`, `create_or_update_file`, `delete_file`, `actions_run_trigger`, `pull_request_review_write`, and `delete_repository`. Admins who want to keep the prompt must configure how write tools behave in Auto mode, and must do it before devices update.